Is the model's message a response or a reply? In the docs of the Anthropic Rust SDK it is a *reply*, and *response* is kept for what answers an HTTP request. The same kind of split separates the API, which *rejects* a request, from the model, which is where a *refusal* comes from. All the *attempts* together make up one *call*, and a problem with a field is described as *missing* or *has the wrong type*. This vocabulary is fixed by the repository's CLAUDE.md, so that each thing has a single word.